**What Cowork does in a bank reconciliation, and what to ask for**

In Cowork, a workspace in Claude, a bank reconciliation starts with Claude reading the bank statements and the chart of accounts from a folder. It then cross-references every transaction against those source documents. Because Claude handles the matching, the prompt should concentrate on what the user needs back. The options are a reconciliation report, correcting journal entries, or both.